Whether faster triage really protects the system is the question behind the north-star number in Anthropic's On-Call Kit, as stated in `eval/replay.md`. To answer it, a team counts its own version of "PRs reverted because a bad merge got through" and puts the trend on a dashboard people already watch. The kit, which has Claude investigate alerts in an incident channel, calls this weekly measure the "bad change escaped" counter.